AI-Firstify is a plugin that appears in the Claude plugin marketplace on claude.com. Its listing describes it as an "AI-first project auditor and re-engineer," meaning it is presented as a tool for reviewing a project and reworking it along AI-first lines. According to that description, the plugin is based on the 9 design principles and 7 design patterns from the TechWolf AI-First Bootcamp.